Now and then, a sandboxed data-cleaning agent finds a truncated token file. The developer's helper opens the existing file and overwrites it in place, so the agent can read it midway through the write.

The file holds a customer's OAuth access token for Linked billing, in the Claude Platform OAuth beta. The way to update it is to write a new file with mode `0600` and rename it over the old one, so the agent never reads half a file. This Python function runs in the sandbox as the agent's user; `tempfile.mkstemp` creates the `0600` file and `os.replace` does the rename:

```python
import json
import os
import tempfile
from pathlib import Path


def write_credentials_file(
    config_dir: Path, profile: str, token: str, expires_at: int
) -> None:
    credentials_dir = config_dir / "credentials"
    credentials_dir.mkdir(mode=0o700, parents=True, exist_ok=True)
    body = {"type": "oauth_token", "access_token": token, "expires_at": expires_at}
    handle, temporary_path = tempfile.mkstemp(dir=credentials_dir)  # mode 0600
    with os.fdopen(handle, "w") as temporary_file:
        json.dump(body, temporary_file)
    os.replace(temporary_path, credentials_dir / f"{profile}.json")
```